What a Zoom app can access is determined by the permissions it requests during OAuth authorization, and those permissions are called OAuth scopes. This definition comes from a reference file shipped with a partner-built Claude plugin that helps plan, build and debug Zoom integrations. That plugin is the Zoom plugin in the GitHub repository anthropics/knowledge-work-plugins, and the file's path within it is `skills/general/references/scopes.md`.